Zero failures across ten thousand items looked like proof that a museum audio-guide team's new history formatter was safe. The team continues visitor Q&A threads in bulk on `claude-mythos-5-1`, and the formatter touches earlier messages.

A clean Message Batches run proves less than that. If an item has no `prefix_mismatch_behavior`, thinking blocks that fail the prefix check (because content before them changed) are dropped or, on some models, let through, and the 400 error "The block is bound to a different conversation" never appears. The items may have held invalid blocks all along.

To make such items visible, send the beta header `anthropic-beta: thinking-binding-controls-2026-08-01` and put this in each item:

```json
{
  "params": {
    "thinking": {
      "type": "adaptive",
      "block_binding": {
        "prefix_mismatch_behavior": "error"
      }
    }
  }
}
```

Any item with a failing block then resolves as `errored`, pointing the team at the threads the formatter altered.